Amazon Bedrock offers Claude Managed Agents in beta, with AWS acting as both operator and biller. Requests go to Amazon Bedrock and carry signatures made with your AWS credentials. The remaining Claude Managed Agents guides describe the Claude API rather than Amazon Bedrock, so their instructions may not transfer unchanged. Review what differs on Amazon Bedrock first, then follow a guide with those differences in mind. One example is that a new agent there needs an inference profile ID and an IAM role.